**Extended thinking in Claude**

Extended thinking is a Claude feature, available through Amazon Bedrock, that gives the model time to reason through a complex problem before it generates its final response. It works like an internal monologue that a developer can follow step by step. The reasoning shows how Claude breaks the problem down, what it considers along the way, and how it reaches its answer. That visibility is useful for understanding and debugging complex tasks. Claude Opus 5 and Claude Sonnet 5 leave the reasoning text out of the response unless the request asks for it.